**Q: I'm new to this, and I think I hit a bug while using the Unbounce Landing Page Builder plugin in Claude. Do I have to copy everything out and paste it somewhere to report it?**

You don't need to copy or paste anything. The Unbounce Landing Page Builder plugin includes a skill called `mcp-feedback`, which records a user's feedback about the Unbounce MCP tools, the tools that the plugin works through, and sends it straight to the team via the `submit_feedback` tool. Bugs are one of several kinds of feedback that it accepts. The skill also takes praise, a feature request, confusion or anything else about those tools.